The shopping agent that Claude for commerce provides for customers keeps its instructions in two places. Its five skills load on demand. Rules on grounding (stating products, prices, availability, and store terms only from tool results), on cart and checkout semantics, and on presentation are not among them: they are written into the system prompt, since the agent needs them on most turns. Claude for commerce is an open-source blueprint for commerce agents on Claude, meant to be forked and adapted.